Claude Managed Agents' reference custom tool loop for Python is an async client, built on `AsyncAnthropic`, that executes custom tools and handles approval requests for a session. It runs on Python 3.11 or newer and needs the `anthropic` package at 2.19.0 or newer. The package minimum is tied to one feature: 2.19.0 was the first version with permission policies on custom tools. An environment that meets only one of the two minimums does not satisfy the loop's requirements.